`category()` and `explanation()` are the accessors on the refusal details object in the Claude Java SDK. That object comes from `response.stopDetails()`, which is included when `stopReason()` equals `Optional.of(StopReason.REFUSAL)`. Reading them takes two levels of `.ifPresent(...)`: an outer one for the details and an inner one for each field, since each is returned as an `Optional`.

```java
response.stopDetails().ifPresent(details -> {
    details.category().ifPresent(category -> System.out.println("Category: " + category));
    details.explanation().ifPresent(explanation -> System.out.println("Explanation: " + explanation));
});
```